Diego writes support macros for an internal tools team. Tickets arrive saying "I can't get my file from Claude, it says 400", and he wants to route some of them to whoever manages the organization's account instead of to the developers.

These requests go to Download File in the beta Files API of the Claude API, `GET /v1/files/{file_id}/content`. Two of the error codes it can return are `claude_code_key_creator_not_member` and `organization_on_hold`, each with HTTP status 400. The code is found in the response body as the value of `error.details.error_code`.

Diego's macro can ask the reporter to copy that field, then route by exact match on either string. It cannot route on the status, because `cmek_key_disabled`, `cmek_key_network_blocked` and `file_not_downloadable` also come back as 400 from this endpoint, and general HTTP errors are possible as well.